An engineer reviewing usage finds that Claude Opus 5.6 spent slightly more tokens on an agentic loop than the total it was given, and nothing halted the run at that number. That outcome is consistent with task budgets, the beta Messages API feature set through `output_config.task_budget`. The figure is an advisory target to pace against, so reaching it does not cause the API to stop Claude. Anyone who needs a hard ceiling pairs the budget with `max_tokens`, the per-request cap on generated tokens.